A minimal Rust program that greets Claude and prints the answer fits in one async `main`, marked `#[tokio::main]` and returning `anthropic::Result<()>`. It picks a model, sets `max_tokens`, supplies one user message, and awaits the response from the Claude API.

```rust
use anthropic::{
    Client,
    types::messages::{MessageCreateParams, MessageParam, Model},
};

#[tokio::main]
async fn main() -> anthropic::Result<()> {
    let client = Client::from_env()?;
    let params = MessageCreateParams::builder()
        .model(Model::ClaudeOpus5_6)
        .max_tokens(1024)
        .messages([MessageParam::user("Hello, Claude")])
        .build();
    let message = client.messages().create(params).await?;
    println!("{}", message.text());
    Ok(())
}
```

In the Anthropic Rust SDK (beta), the request types are imported from `anthropic::types::messages`, the client comes from `Client::from_env()`, and the sending method is `messages().create()`.